**Detecting a named agent at Claude Code session start**

When someone launches Claude Code with `claude --agent <name>`, a hook running at the start of the session can learn which agent was chosen. Claude Code includes the agent's name in the JSON input it sends to `SessionStart` hooks, next to fields such as `source`. The optional field that carries it is `agent_type`.